`ANTHROPIC_GOOGLE_CLOUD_WORKSPACE_ID` is one of a pair of environment variables, the other being `ANTHROPIC_GOOGLE_CLOUD_PROJECT`, that direct `ant`, Anthropic's command-line tool for the Claude API, to Claude Models on Google Cloud (Anthropic managed):

```sh
export ANTHROPIC_GOOGLE_CLOUD_PROJECT="<project>"
export ANTHROPIC_GOOGLE_CLOUD_WORKSPACE_ID="<workspace-id>"
```

The same values can be passed as `--google-cloud-project` and `--google-cloud-workspace-id`. Setting them doesn't guarantee that they are used, since other credentials can outrank them. The OAuth sign-in `ant auth login` doesn't apply on this platform.